At an accounting practice, policy documents sit on the company's shared sites, working files sit in personal cloud storage, client correspondence comes by email, and quick questions happen in team chat, all through Microsoft's products. A senior partner wants Claude to reach these without her switching windows.

The Microsoft 365 plugin in the Claude Marketplace covers this with a single connection. A plugin links apps, data and tools to Claude, and this one gives access to four services directly in Claude: SharePoint, OneDrive, Outlook and Teams. It is one of the marketplace's "Most popular" plugins, the ones it says teams reach for first. She would add it from the plugins part of claude.com/marketplace.